Years ago, a data scientist at an energy utility wrote her forecasting model's training loop by hand in PyTorch, with no higher-level trainer around it. She now wants that same code to take part in federated training and is unsure whether hand-written loops are covered by any conversion help.

They are. The `nvflare-convert-pytorch` skill, part of the NVIDIA FLARE plugin for Claude, converts existing plain or manual PyTorch training code into an NVFLARE (NVIDIA FLARE) federated job. Its description says to use it when the user names plain PyTorch, so she states that in her request.

The method has three named parts: Client API model exchange, local validation, and job export. This differs from the plugin's other converters. `nvflare-convert-huggingface` uses `flare.patch(trainer)` and `nvflare-convert-lightning` uses the Lightning Client API patch, while her manual loop is converted through Client API model exchange.